Marco maintains automation for a marketing agency and plans to look up an access group in its Anthropic organization by its label, "Designers". A colleague asks whether two groups could carry that same label.

They could. In the Anthropic Terraform provider (public beta), the `anthropic_beta_rbac_groups` data source reads RBAC (role-based access control) Groups into a list named `items`. Each entry has a `name` (String), the name of the RBAC Group, which is "Not uniqueness-enforced." A search on `name` may therefore match more than one entry.

Each entry also has an `id` (String), the ID of the RBAC Group. Marco can use `name` for readable output, but when his automation must refer to one particular group he should record that group's `id` and handle the case where several groups share a name.